Updating only one list isn't enough when a second workspace on Claude Platform on AWS is going to share an AWS KMS key whose policy has several. Every list in the CMEK (customer-managed encryption keys) key policy needs the new workspace before the key is attached, and the two kinds of list take different identifiers. A workspace ARN has the form below, where `<WORKSPACE_ID>` starts with `wrkspc_` and is not the compartment ID:

```text
arn:aws:aws-external-anthropic:<REGION>:<AWS_ACCOUNT_ID>:workspace/<WORKSPACE_ID>
```

That ARN belongs in each `aws:SourceArn` array, while the compartment ID belongs in the `StringEquals` entry.